A marketing coordinator asks Claude in #campaigns how the company labels its quarterly launches, and the answer reflects a naming rule that was only ever discussed in #product. Nobody on her team mentioned it, so she wonders whether something is broken.

This is intended behavior in Claude Tag, the Claude that teams on Team and Enterprise plans tag in Slack. It records memories as it works, and where a memory lands depends on the channel it was made in. Public channels can add to the shared workspace memory, so a note saved there from one public channel is available when someone asks in another.

When a team doesn't want its notes to carry over, for instance because its draft launch names would confuse other teams, the work belongs in a private channel. There Claude Tag reads the shared memory but writes only to that channel's own store.